**How to Use the General Legal Connector in Claude**

The General Legal connector links Claude to the law firm General Legal. These steps cover a matter, which is one legal project with the firm, from connection to download.

**1. Connect.** Sign in with your General Legal account. If you do not have one, you can create it while connecting. General Legal's listing in the Claude marketplace states that your documents are visible only to your own organization.

**2. Start a matter.** Either a question or a document can be the starting point.

**3. Upload files.** The listing says that contracts and other documents can be uploaded securely.

**4. Follow progress.** Review status can be tracked across your matters.

**5. Talk to your attorney.** Messages to the attorney go in the matter thread, the conversation attached to that matter.

**6. Collect the result.** Versions that have been reviewed and released are available to download.

The connector supplies eight tools, the named operations that it makes available in Claude:

```
confirm_upload
download_contract
list_contracts
list_deals
list_thread_messages
reply_to_thread
start_deal
upload_document
```

Two of the names refer to uploading (`upload_document` and `confirm_upload`), two to threads (`list_thread_messages` and `reply_to_thread`), two to contracts (`list_contracts` and `download_contract`), and two to deals (`start_deal` and `list_deals`). The word "matter," which General Legal uses in its description of the connector, does not appear in any tool name.